The file `partials/rules/fund-health.md`, in the GitHub repository `anthropics/claude-for-financial-advisors`, holds the fund-health rules of Anthropic's Claude for Financial Advisors plugin. It covers the fund-health content that a connected platform returns about a portfolio's holdings, which means the platform's health flags on the funds held and the fund ideas beside them. The rules hold whichever read returns that content. It may come from the platform's fund-health read, or from a further read such as concentration and flagged issues.